The outbound address of the proxy belongs on your IP allowlist. This requirement holds when IP allowlisting is on and you are setting up the self-hosted Agent Proxy (public beta), the Claude Code component that runs on its own Linux VM or Kubernetes pod and carries self-hosted runners' calls to the Anthropic API.